The prior-auth-review-skill, a skill in Anthropic's anthropics/healthcare repository for payer review of prior authorization (PA) requests, tells Claude to check at startup whether `waypoints/assessment.json` exists. If the file is present and its status is not "assessment_complete", Claude is to offer to resume:

```
Found incomplete PA request: [Request ID]
Resume this request? (Y/N): ___
```

Answering Y loads the assessment and continues to Subskill 2 (Decision & Notification). Answering N archives it and starts a new request. When the file does not exist, the review begins at Subskill 1 (Intake & Assessment).